**Worked example: picking up a branch in an existing worktree**

Marta runs Claude Code 2.1.108, released April 14, 2026. Her repository has a git worktree, a second working directory for the same repository, that holds a half-finished feature.

She starts in the repository directory and runs `/resume`. The list is short, because 2.1.108 made the picker show sessions from the current directory by default. She presses `Ctrl+A` to check the sessions of all projects, sees nothing more relevant there, and picks a session from this directory.

Next she asks Claude to continue in the feature worktree. The `EnterWorktree` tool could do this from version 2.1.105 (April 13, 2026), which added a `path` parameter for switching into a worktree that already exists. The parameter covered worktrees of the current repository, and hers is one.

She notices that an old agent worktree from last week is gone. Its pull request had been squash-merged. Version 2.1.105 improved stale agent worktree cleanup to remove such worktrees, which had previously been kept indefinitely.

Well into the conversation, Marta considers a different model and opens `/model`. Claude Code warns her before the switch, a behavior added in 2.1.108: changing models mid-conversation means that the next response re-reads the full history uncached. Her history is long, so she keeps the current model and finishes the feature with it.